Swapping credentials is the plan at a trivia-night question generator: a message lookup returned 404 with an access token, so the developer intends to cycle through every key the company has until one works.

With Enterprise Frontier Safeguards (EFS), retrying doesn't fix this 404 in two cases. An access token can't read a message in the organization that carries the customers' traffic. And if the message came from a workspace that is, or once was, linked to a user profile, no key or access token can read it, so the whole rotation would fail.

The fallback depends on who holds the bucket. If the trivia company holds it, the developer looks there for the message's Transcript. If the customer holds it, say a pub chain, the customer does the review.